`roles`, a field in the Claude API's Get Compliance Group response (`GET /v1/compliance/groups/{group_id}`), lists the IDs of the roles assigned to the group. Its type is an array of strings or null, so calling code should check for null before looping over it. A group with two roles returns:

```json
"roles": [
  "rbac_role_01SGBg3kEnZrdsVR2QmyJbvD",
  "rbac_role_01HtCd4mFoAseWS3RnzKcwE7"
]
```